Content capture and slide extraction are uses for live Zoom screen share data, while recording, AI vision, thumbnails, and active participant selection are uses for live Zoom video. Both media types arrive at the developer's backend as H.264, JPG, or PNG. The partner-built Zoom plugin's `zoom-rtms` skill records these formats and use cases for Zoom Realtime Media Streams (RTMS).